An embedded-systems engineer works in a repository with an unusual build script and a test command nobody would guess. He wants his coding agent to run the right commands and react when they complain.

Toolchain-based verification in Claude Code covers this case. As Delba de Oliveira's July 22, 2026 article describes it, Claude aims to catch and act on error codes and warnings from any tool the developer provides, such as a linter. The article recommends, as a good practice, listing the exact build and test commands in `CLAUDE.md`, a markdown file, so Claude doesn't have to infer them.

The engineer therefore opens `CLAUDE.md` and writes out the build command and the test command precisely as he types them in his terminal. The errors and warnings those tools produce are the signals Claude aims to act on.